Priya maintains a workflow job in the anthropics/claude-code repository that calls Claude, and the job now has to reach a server it never contacted before. She needs to know where permitted destinations are recorded and what she must not disturb while adding one.

The network allow list is the file `.github/egress-firewall.yaml`. It names the hosts that jobs calling Claude may reach, besides any that GitHub's firewall allows by default. The repository's CLAUDE.md says to follow that file's header when adding a host, so Priya reads the header first and adds her entry the way it describes.

She also leaves this setting alone:

```yaml
mode: enforce
```

CLAUDE.md says to keep `mode: enforce` because it is what makes the firewall block every host that is neither listed nor allowed by GitHub's defaults.